**MISSING_REQUIRED_CLIENT_CAPABILITY (`-32021`) in the MCP Tasks Extension**

MISSING_REQUIRED_CLIENT_CAPABILITY, code `-32021`, is the JSON-RPC error that the Model Context Protocol (MCP) Tasks Extension (SEP-2663, created 2026-04-27) shows in its example for an undeclared capability. When a client requests task status notifications without declaring the `io.modelcontextprotocol/tasks` extension capability, the server MUST return a JSON-RPC error specifying the missing capabilities. The `message` text below is non-normative.

```json
{
  "jsonrpc": "2.0",
  "id": 12,
  "error": {
    "code": -32021,
    "message": "Missing required client capability",
    "data": {
      "requiredCapabilities": {
        "extensions": {
          "io.modelcontextprotocol/tasks": {}
        }
      }
    }
  }
}
```